Major versions of Anthropic's client SDKs are each tied to one default Claude API version. Every major version of the Python, TypeScript, C#, Go, Java, PHP, Ruby, or Rust (beta) SDK sends a single API version by default. Moving to a new API version, `2026-10-21` for example, is done by upgrading to a new major version of the SDK.